**Decision guide: where Claude Managed Agents run tools and what they connect to**

Several May 2026 releases give Claude Managed Agents developers choices about tool execution and connectivity. Start from the need and pick the matching feature.

**"Tool execution should happen somewhere other than Anthropic's infrastructure."** Use a self-hosted sandbox. Available for Claude Managed Agents since May 19, 2026, it is the alternative to having Anthropic's infrastructure run the tools.

**"The MCP server sits inside our private network."** Use MCP tunnels, which let you connect to MCP servers in a private network. They arrived on May 19, 2026 as a research preview, so weigh that status in your planning.

These first two needs are separate. A self-hosted sandbox concerns where tools execute, while an MCP tunnel concerns reaching a private MCP server.

**"A running session needs a different tool or MCP server setup."** Update the session in place. Claude Managed Agents lets you change the agent's MCP server and tool configurations associated with an active session.

**"We access Claude through Claude Platform on AWS."** Claude Platform on AWS is the Claude API on Anthropic-managed infrastructure, reached through AWS with AWS billing and IAM authentication. On May 29, 2026, three Managed Agents features became available there:

- webhooks
- multiagent orchestration
- self-hosted sandboxes

That release added new IAM actions and a managed policy named `AnthropicSelfHostedEnvironmentAccess`. A team that wants self-hosted sandboxes on this platform should review both when setting up permissions.